A marketing agency is exporting the spreadsheets and slide decks that Claude produced during staff chats. The developer notices two styles of identifier in the results and starts writing a router that picks a different download path for each style.

No router is needed for these files. In the Claude Compliance API, a chat message lists its generated files in the `generated_files` array, whose IDs take either the `claude_file_...` or the `claude_gen_file_...` form. The generated-file endpoints, `/v1/compliance/apps/chats/generated-files/*`, accept every ID in that array. For content or metadata, send all of them there.

An ID in a form these endpoints do not accept, such as a chat ID placed in the path by mistake, returns a 400 `invalid_request_error`:

```text
Invalid claude_gen_file_id format: 'claude_chat_01H5CWunD7RpVJ5bHa8RCkja'
```

The value quoted in the message shows which ID was sent, which helps locate the mix-up.